**Reusing the bundled assistant-ui files from the Claude Managed Agents quickstart**

A developer who wants to reuse files such as those in `components/assistant-ui/` from the assistant-ui × Claude Managed Agents quickstart in anthropics/claude-quickstarts may do so at no charge, provided that all copies or substantial portions carry both the copyright notice and the permission notice. The allowed acts are using, copying, modifying, merging, publishing, distributing, sublicensing and selling. No warranty of any kind comes with the code, which is supplied "as is", and neither authors nor copyright holders bear liability for claims, damages or other liability. These terms are those of the MIT license covering the assistant-ui components.